Two people at a drone-mapping firm are about to trade duties: the organization admin on Claude Platform will step down to developer, and a senior developer will take over as admin. The team wants to know who will still reach the flight-report generator on Monday.

Access to workspaces, the sections that divide an organization's API usage, shifts with organization roles. An admin or billing member demoted to user or developer loses access to every workspace except those where a role was assigned to them manually. The outgoing admin therefore keeps the flight-report workspace only with a manually assigned role there, and otherwise must be added to it like any developer. The incoming admin needs no such step, because promotion to the admin or billing role brings automatic access to all workspaces.